**Wrong network or too little scope?**

A project tags request to the Claude Admin API (beta) can be refused for where it came from or for what its key may do. An Admin API key that's missing the scope a request needs gets a `403` error carrying no error code. A request sent from an address that the organization's IP allowlist doesn't include also gets a `403`, and it has to be sent again from an allowed address. That second case is labeled `ip_not_in_allowed_range` in `error.details.error_code`.